Extra context from unrelated work, related jobs split across several tasks, and finished deliverables you didn't need are three things to trim when you keep hitting Claude Cowork's usage limits. The matching fixes are opening a fresh conversation when the topic changes, combining related jobs in a single task, and saying up front that you want only a quick answer and no file. To check where you stand, open Settings > Usage.